What gets saved and what gets shown differ when hill-climbing a Claude-powered app on a fixed eval. The analyzer, whose job is to suggest the next edit, reads transcripts from the train cases and no others, since tuning on the cases used for scoring would mislead. Test cases are still recorded in full, as is each repeat run (rep) of any case. All of these transcripts are stored one per file under the name `traces/<id>_rep<k>.json`.